Project tags, available to eligible Claude Enterprise organizations, is not confined to projects despite its name. An Owner can also let people tag chats and sessions that sit outside projects. The tags in question are codes the organization already uses, like a charge code or client-matter number, and extending them to chats and sessions outside projects is a choice the Owner makes.